**A failed result in place of no result**

Every call in a Claude Messages API response needs a result before an async tool loop stores that response, including a call to a tool that the program has no code for. Anthropic's Python example covers this by reporting a failure. The `tool_result` reuses the call's ID, names the tool in its content and sets `"status": "failed"`:

```python
{
    "type": "tool_result",
    "tool_use_id": call.id,
    "content": f"Unknown tool: {call.name}",
    "status": "failed",
}
```

This block is the unknown tool result, and it is sent with the other answers to that response.